The initiating-coverage skill's quality checklist, in the equity-research plugin of anthropics/financial-services, specifies what the projections in the XLS financial model must contain. The model holds 3-5 years of historical data and 5 years of forward projections, running from FY+1 through FY+5. Revenue is broken down by product, geography and channel. The full P&L (profit and loss statement) has 40-50 line items, the full cash flow statement 30-40, and the full balance sheet 35-45.